A prompt that loses half its text has not necessarily made users wait less. What counts is which portion of the wait on the Claude API call a shorter prompt affects in this particular code. A sound answer therefore lists the prompt's contents, identifies the material that could go, and names the part of the wait that would move. In `/claude-api latency-optimize`, the workflow for cutting time per completed task, this analysis falls under the Input tokens lever.